A company that wants Claude to follow the same rules for every employee in chat, Claude Cowork, and Claude Code can have an owner set those rules centrally. On Team and Enterprise plans, the feature that does this is called organization instructions. Its reach has limits: people working in Claude for Word, Claude for Outlook, Claude for Excel, or Claude for PowerPoint won't see the rules applied there.